Claude Code 2.1.333 added single-agent stopping for workflows. When a workflow has several agents running, Claude can stop one of them, and the remaining agents keep going. The changelog gives this ability to Claude itself and lists it among the additions of the 2.1.333 release.